**Writing your own tool lookup**

Some developers building on Claude Platform prefer to write the logic that decides which tools match Claude's needs. They can: tool discovery may run client-side, in code that the developer controls, so tools still load on demand instead of all at once. This approach is called a custom tool search implementation. It stands alongside the server-side tool search tool, where Anthropic performs the search.